Jonas is onboarding a new integration at a publishing house. He needs to store a login for his agent setup and then check which logins are already kept alongside it. He searches his TypeScript client for `client.beta.credentials` and comes up empty.

In the Anthropic TypeScript SDK, beta Managed Agents credentials are nested under vaults, so the path runs through `client.beta.vaults.credentials`. Creating and listing both take the ID of the containing vault, `vaultID`, as the first argument, and both use the same URL:

```ts
client.beta.vaults.credentials.create(vaultID, { ...params });
// POST /v1/vaults/{vault_id}/credentials -> BetaManagedAgentsCredential

client.beta.vaults.credentials.list(vaultID, { ...params });
// GET /v1/vaults/{vault_id}/credentials -> BetaManagedAgentsCredentialsPageCursor
```

Jonas therefore needs a vault's ID in hand first. With it, `create` gives him a `BetaManagedAgentsCredential`, and `list` shows that vault's credentials as a `BetaManagedAgentsCredentialsPageCursor`.